Wall Street analysts, public investors and enterprise buyers do not share a vocabulary or a set of evaluation standards, so a growing startup has to present its product's value differently to each. It also needs basic go-to-market materials, including sales playbooks, market segmentation, a messaging architecture, an analyst relations strategy and metrics narratives for investors. For Scale-stage founders, Anthropic's Founder's Playbook gives this work to Claude, which can help create the materials from scratch and adapt the value propositions per audience.